Advolve's platform changed how its clients staff their advertising work, according to Anthropic's case study. Operations that previously required large teams ran efficiently with lean staffs, and they maintained human-level performance while doing so. Advolve is a B2B Service-as-a-Software company that uses Claude as the central orchestrator of a platform automating the digital customer acquisition process.